`list_content` is the browsing tool of the Claude Academy connector, which gives Claude read-only access to Anthropic's free learning site. It lists everything published on Academy and accepts optional filters for kind or product. Courses appear with their lesson count, and items with video state how many. Individual lessons are left out of the list unless `kind=lesson` is requested; they can also be reached through their course.